Customers of a print shop ask whether a given paper is in stock. The shop's .NET developer already has a `LookUpStock` method and needs Claude to call it, preferably without writing the back-and-forth by hand.

The C# SDK's tool runner, in beta, runs that loop. Describe the method as a `BetaRunnableTool`: a `Name`, a `Definition` of type `BetaTool` holding the input schema, and an async `Run` delegate that does the work. `Required` lists the mandatory fields.

```csharp
var client = new AnthropicClient();

var stockTool = new BetaRunnableTool
{
    Name = "check_stock",
    Definition = new BetaTool
    {
        Name = "check_stock",
        Description = "Get the stock level of a paper type.",
        InputSchema = new InputSchema
        {
            Properties = new Dictionary<string, JsonElement>
            {
                ["paper"] = JsonSerializer.SerializeToElement(new { type = "string" }),
            },
            Required = ["paper"],
        },
    },
    Run = async (toolUse, cancellationToken) =>
        await LookUpStock(toolUse.Input["paper"].GetString()!, cancellationToken),
};

var runner = client.Beta.Messages.ToolRunner(
    new MessageCreateParams
    {
        Model = Model.ClaudeOpus5_6,
        MaxTokens = 1024,
        Messages = [new BetaUserMessageParam { Content = "Is A3 matte in stock?" }],
    },
    [stockTool]
);

Console.WriteLine(await runner.RunUntilDoneAsync());
```

The tools go in as the second argument of `ToolRunner`, after the message parameters.